**Picking tool arguments out of a Claude stream in Python**

A streamed Claude API response mixes several kinds of events, so a Python loop has to recognize which chunks hold tool arguments. It does so by testing each chunk's type:

```python
for chunk in stream:
    if chunk.type == "input_json":
        # Process the partial JSON chunk
        print(chunk.partial_json)
        # Or use the complete snapshot so far
        current_args = chunk.snapshot
```

Here the loop prints each new JSON fragment and keeps the accumulated arguments in `current_args`. The chunks that pass the test are `InputJsonEvent` events, whose type string is `"input_json"`.